The data handling status of Claude Managed Agents (beta) names three applicable endpoints:

- `/v1/agents`
- `/v1/sessions`
- `/v1/environments`

For all three, the feature is not eligible for HIPAA. It is also not eligible for zero data retention (ZDR), except for self-hosted Managed Agents under Legacy ZDR. Environments define the sandbox configuration where an agent runs, and sessions run the agent in a sandbox.